Legal teams handling sensitive data have the option of running Claude inside sandboxed containers. Network controls, credential isolation, and audit logging come built into the SDK, according to Anthropic. These four measures are what the company lists on its Claude for legal teams page, where they appear together under the title "Configured for sensitive data".